Should a failed request from a Claude message batch be retried as it is? A server error is safe to retry, but a validation error needs a fix first. For an `errored` Message Batches API result in TypeScript, `invalid_request_error` identifies the validation case and other types are handled as server errors. The type is read from the doubly nested `result.result.error.error`, as in this loop over the created batch `messageBatch`.

```typescript
const fix = [];
const retry = [];
for await (const result of await client.messages.batches.results(
  messageBatch.id,
)) {
  if (result.result.type !== "errored") continue;
  if (result.result.error.error.type === "invalid_request_error") {
    fix.push(result.custom_id);
  } else {
    retry.push(result.custom_id);
  }
}
```